A project coordinator at a regional bank has several early reports about a legacy loan system on her desk and has to decide who should read each one. They came from Anthropic's Code Modernization plugin for Claude Code, and the plugin's README suggests a reviewer for every one of them.

`PREFLIGHT.md` goes to whoever owns the build. It holds the five answers (to questions that only a person can answer, such as whether the code can build and test here), the scope boundary and the build checks. `ASSESSMENT.md` and `REPORT.html`, the single page with everything found so far, go to the engineering lead or sponsor. `topology.json` and `TOPOLOGY.html` go to engineers who know the system. These pairings are the README's suggestions, so she uses them to route each file to the matching colleague.